A graduate weighing security careers wants to know who at an AI company watches for intruders, as opposed to who tries to break in on purpose to find weaknesses. At Anthropic, the watching job belongs to the Detection Platform Engineering team, whose technical lead is Jackie Bow. The team does defensive cybersecurity, which means detecting threats and responding to potential breaches rather than probing for vulnerabilities. Its work has three parts. It monitors systems for suspicious activity. It triages security alerts, sorting them to work out which are real threats. And it investigates anomalies before they become incidents. A graduate who enjoys hunting for holes in software would be looking at a different kind of role; one who likes following a strange signal until it is explained would recognize what Bow's team does.